Consider a loop that rewrites text an app's customers will read, scoring each rewrite on a fixed eval of the Claude-powered app. Under the default flow of eval hill-climbing, the edit would be applied first and reviewed later. For customer-facing copy the recommendation is to reverse that order, and the same holds for legal, medical or regulated content and for whatever the owner has said a human must own. In those cases the loop shows each diff and waits for a yes or no, a choice saved in `_state.json` under `approve_each_round`.